**Same skill, accepted at one company and refused at another**

A contract technical writer carries a skill with 600 KB of style guide text between two clients. Both run Claude Desktop on third-party (3P) with skill scanning on, the security check for skills that users add. One client's app saves the skill, and the other refuses it.

The difference is each organization's model list. If the list has a model that allows larger skills, such as Claude Opus 5.5, under a recognized ID, the ceiling is 1 MB of text. With any other list, Claude Desktop refuses a skill that has a text file over 100 KB or more than 400 KB of text.

Version matters too: before Claude Desktop 18.35363.0, the 100 KB and 400 KB limits hold for every model list. At the stricter client, she trims the skill to fit both numbers.